According to the write-spec skill in Anthropic's product-management plugin, the success metrics in a feature spec, the measures that show whether the feature worked, should be specific and measurable. The skill gives "improve user experience" as an example of a vague metric to avoid. In its guidance on targets it draws a similar contrast, preferring "50% adoption within 30 days" to "high adoption".